**Q: Where does `eager_input_streaming` belong, inside `input_schema` on the large property? And is there a catch to turning it on?**

It belongs one level up. In a Python tool definition dict for the Claude API, it is a top-level key alongside `name`, `description` and `input_schema`:

```python
tools = [{
    "name": "write_file",
    "description": "Write text to a file at the given path",
    "eager_input_streaming": True,
    "input_schema": {
        "type": "object",
        "properties": {"path": {"type": "string"}, "contents": {"type": "string"}},
        "required": ["path", "contents"],
    },
}]
```

With the flag set, a large input such as a file's `contents` streams while Claude generates it. The catch is that the server no longer validates that tool's input. Your code takes over the job and has to check the parsed arguments before it runs the tool.